Partial use of Enterprise Frontier Safeguards (EFS), the beta Zero Data Retention offering from Anthropic, relies on separate workspaces on Claude Platform. One workspace can't use EFS for some models and not for others. An organization that wants EFS on only some traffic keeps that traffic in its own workspace with EFS enabled, then chooses the workspace for each request by API key or by workspace ID.